**Detailed, structured prompts for complex visual analysis**

A detailed, structured prompt guides Claude through specific analysis steps instead of asking for a simple assessment. The Claude Academy course "Claude with Amazon Bedrock" calls it the key to success in complex visual analysis such as fire risk assessment from satellite images. In this Python example, `prompt` holds that structured text, and `add_user_message` and `chat` are the course's helpers for adding the user message and getting Claude's response.

```python
with open('./images/prop7.png', 'rb') as f:
    image_bytes = f.read()

messages = []

add_user_message(messages, [
    {"image": {"format": "png", "source": {"bytes": image_bytes}}},
    {"text": prompt}
])

response = chat(messages)
```